**Q: I'm writing my own MCP client. Can I work out the expected issuer when the callback arrives and match it loosely, say ignoring case or a trailing slash?**

Neither shortcut is safe. The mix-up attack mitigation in SEP-2468, the Model Context Protocol (MCP) proposal created 2026-03-25, rests on two conditions. First, the client must establish the expected issuer before redirecting the user to the authorization server. Second, the received `iss` (issuer) parameter must be checked against that value with an exact simple string comparison. If the two strings don't match exactly, the client must treat the response as invalid and abort the authorization flow. Loose matching or late discovery removes what the protection depends on. The SEP is a Final record of the accepted design, and the current MCP specification is authoritative.